`exceptions` is a required field of the pulse day record, the per-site, per-production-day record that `morning-plant-pulse` writes in the claude-for-manufacturing plugin (Anthropic's claude-plugins-official repository). It is a list of objects, each with `ref`, `kind` and `commitment_impact`. Class 6 records are never in the list unless they carry `contradicted_by` in the dataset, and such an entry has `kind` set to `one_sided_contradicted`. The contract's sample data includes this entry:

```yaml
exceptions:
  - { ref: WO-88412, kind: late_job, commitment_impact: "Example Hydraulics PO ships 2 days late" }
```